A developer starting a shopping or merchant agent on Anthropic's commerce-agents packages should not expect questions about expected scale, budget or which model tier to use. Those questions are excluded on purpose, since, in the instruction's words, "the config defaults hold until evals say otherwise." The rule is given to Claude by `/scaffold-commerce-agent`, the interview-and-scaffold command of the commerce-builder Claude Code plugin, published in `anthropics/commerce-agents` on GitHub.